**Design note: which controls the Claude apps gateway enforces itself**

When you design a managed policy in `gateway.yaml`, sort each key in its `code` or `cli` block by who enforces it: the gateway server together with the Claude Code CLI, or the CLI only.

**Enforced by gateway and CLI.** Model access has a server-side check. `availableModels` is the allowlist, and because the gateway tests it at `/v1/messages`, patching the client doesn't bypass it. Pair it with `enforceAvailableModels: true` so that Default resolves to a model within the list.

`deniedModels` and `availableModelsMatch` narrow the allowlist by blocking particular models or versions that it would otherwise permit. A request for a blocked model gets a `400` at `/v1/messages`, and the model is missing from `/v1/models`. The gateway performs this check from Claude Code v2.1.299 on the server. Clients perform theirs from v2.1.283, and older clients ignore both keys.

**Enforced by the CLI only.** `permissions`, `allowManagedPermissionRulesOnly`, `env`, `hooks`, and `managedMcpServers` belong here. Two of them tighten how developers can loosen permissions:

```yaml
cli:
  permissions:
    disableBypassPermissionsMode: disable
  allowManagedPermissionRulesOnly: true
```

The first blocks `bypassPermissions`, the mode that skips permission prompts, along with the `--dangerously-skip-permissions` flag. The second limits which permission rules from developers' own user and project settings apply.

`managedMcpServers` supplies remote MCP servers to every developer whom the policy matches, in addition to the servers they add themselves. Only `http` and `sse` servers are supported. The key needs Claude Code v2.1.259 or later on both the gateway server and the clients. An earlier client ignores it, so a developer on such a client doesn't receive the servers.